**Claude Academy enrollments in the Admin API: what they are and who can read them**

Anthropic publishes courses on using Claude at Claude Academy, found at academy.claude.com. Whenever a member of an organization takes one of those courses, the record of that one member in that one course is called an enrollment. The Admin API includes an endpoint that lists an organization's enrollments, which lets the organization's own software display who took each course and who finished it.

Access is narrower than the Admin API as a whole might suggest. Only Claude Enterprise organizations can call the enrollments endpoint, and an Enterprise organization that has HIPAA readiness enabled cannot use it.

An eligible organization also needs the right credential: an Enterprise Admin API key that carries the `read:academy` scope. The organization's primary owner creates this key in claude.ai. Two properties of the key shape how a team plans for it. First, the scope has to be present when the key is made, since `read:academy` cannot be attached to a key that already exists. Second, the key reads data only from the organization in which it was created.

Typical uses are feeding completed courses into a learning management system, joining completions against an internal list of teams or departments, and recognizing members who earn a badge. An administrator who only wants to look at the organization's report, with no programming involved, can open **Org reports** inside Claude Academy.